**Q: Could someone give me a cheat sheet? Fable, Opus, Sonnet, Haiku: which need points to which one?**

Anthropic's model selection matrix pairs four needs with four Claude models to consider starting with:

| Need | Starting model |
| --- | --- |
| Highest capability available | Claude Fable 5.2 |
| Complex agentic coding and enterprise work | Claude Opus 5.6 |
| Speed and capability together, for well-scoped coding, agent, and enterprise workloads | Claude Sonnet 5.6 |
| Lowest latency and price | Claude Haiku 5.5 |

Claude Opus 5.6 and Claude Sonnet 5.6 both cover coding and enterprise work, so the deciding question between them is whether the job is complex or well scoped. Each row is a suggested first model to test, and most workloads start with Claude Opus 5.6.